Gustavo runs a small print shop and has never felt at home in a black terminal window. A friend told him that command-line tools could save him hours of repetitive file work, but he doesn't know the syntax and is wary of learning it.

Desktop Commander, an extension on the Claude marketplace, is aimed at people in his position. Its listing claims that the extension "bridges technical skill gaps by providing full command-line superpowers through an interface that understands your intent and handles complexity automatically." In other words, the listing says that Gustavo can state what he wants done in natural language, while the extension, which has access to his local files and terminal, takes care of the technical steps. He installs it through the "Add to Claude" button on its marketplace page.